**Q: Our test install of self-hosted Claude Managed Agents 0.17.0 makes everyone an admin and still has the API key from the example config. Can we upgrade to 0.20.0 first and tidy that up later?**

Fix both first, because either one prevents 0.20.0 from starting.

The new release refuses to run when `admin` goes to everyone, whether through `default_role` or through a group pattern like `*`. Assign `admin` to named groups only. Plan for the effect on other users: a caller with a lower role can see only the things that caller created.

It also won't start with the sample server API key, `<pick-a-strong-server-api-key>`. That value is publicly known, so replace it with a key of your own.